**Carry-to-vol ratio**

The carry-to-vol ratio is the metric that the `/analyze-fx-carry` command in the LSEG Financial Analytics Plugin computes when it assesses the volatility risk of an FX carry trade. The command defines it as annualized carry divided by ATM (at-the-money) implied volatility:

```
carry-to-vol ratio = annualized carry / ATM implied vol
```

Claude calculates it after calling `fx_vol_surface` for the currency pair.